**Skill descriptions in Claude Code**

The `description` of a Claude Code skill supplies the keywords Claude uses to decide whether that skill applies. Skill names always load, but when many skills are present, some lose their descriptions entirely, which can remove those keywords. Write descriptions that are short and that lead with words a request would contain.

```markdown
---
name: api-testing
description: Testing patterns for the API package. Use when writing or modifying tests in packages/api/.
---
```